Between requests, a community garden app stores each conversation in a small cache that keeps only pieces with something to display or run. One piece of Claude's reply has no visible text, so it never reaches the cache, and the follow-up request is rebuilt without it.

That piece is a `thinking` block, and the Claude Messages API still requires it during tool use even when its `thinking` text is `""`. It also carries a `signature` value. The cache should save the block whole and return it in the `assistant` message alongside the `tool_use` block, which is Claude's call to the app's function:

```json
{
  "role": "assistant",
  "content": [
    { "type": "thinking", "thinking": "", "signature": "EosnCkYICxIMMb3L" },
    {
      "type": "tool_use",
      "id": "toolu_01T1x1fJ34qAmk2tNTrN7Up6",
      "name": "get_weather",
      "input": { "city": "San Francisco" }
    }
  ]
}
```

Storing the response's entire `content` array avoids the loss.